**An `ArgumentError` from combining two compaction settings in Ruby**

An `ArgumentError` from the Anthropic Ruby SDK's beta tool runner can point to a `compact_*` edit in `context_management`. Two sequences produce it. In one, a compaction has been scheduled and has not yet run when such an edit is added. In the other, the edit is already present when a compaction is scheduled. The scheduling call involved in both is `#compact_before_next_turn`, which belongs to the `compact-2026-09-04` beta.